**Pull request description: stop comparing serialized tool input in the shipping assistant (Python, Claude API)**

*What broke.* The shipping assistant gives Claude a tool that quotes delivery rates. When Claude calls the tool, it supplies the arguments as JSON, which we call the tool input. Our handler skipped duplicate quotes by comparing the serialized input of each call with strings that we had stored earlier. After we moved to a newer Claude model, those comparisons began to fail.

*Cause.* Claude model versions differ in how they escape Unicode characters and forward slashes in tool input JSON. Two strings can describe the same arguments and still be unequal. These strings are illustrations and are not tied to particular models:

```python
import json

stored = '{"city": "Zürich", "lane": "CH/DE"}'
incoming = '{"city": "Z\\u00fcrich", "lane": "CH\\/DE"}'

stored == incoming                          # False
json.loads(stored) == json.loads(incoming)  # True
```

*Change.* The handler now parses both sides with `json.loads()` and compares the resulting values. A JavaScript service with the same symptom would use `JSON.parse()`.

*What this PR deliberately avoids.* An earlier draft replaced `\/` with `/` and kept the string comparison. That draft was dropped, because tool-handling code on the Claude API should never do raw string matching on serialized input. A replacement rule repairs one spelling and leaves the Unicode case broken.

*For reviewers.* Please search the remaining handlers for `==`, `in` and `startswith` applied to unparsed tool input, and list any hits in the comments so that they can be converted too.